**Shortcuts in Claude in Chrome**

Shortcuts are the older way, before skills, to reuse a prompt in the Claude in Chrome extension. They work only in the classic side panel, on Team and Enterprise plans. There, a user saves a prompt that works well as a shortcut, types "/" in the chat to reach saved ones, and selects one to apply the same instructions instantly. Editing and deleting happen in the extension settings. On Pro and Max plans, shortcuts no longer run, though saved ones can still be seen and copied in those settings.